**`PostToolBatch`**

`PostToolBatch` is a hook event that only the TypeScript version of the Claude Agent SDK provides; the Python SDK doesn't have it. A callback registered for it runs when a full batch of tool calls resolves. It fires once per batch, before the next model call, so a typical use is to inject conventions a single time for the whole batch.